**I'm new to this repo and wrote a little demo script for the Anthropic Python SDK. Can I add it somewhere, and how would I run it?**

Put it in the `examples/` directory of anthropics/anthropic-sdk-python. The SDK's code generator does not modify files there, so they can be freely edited or added to. Save your script as `examples/<your-example>.py` and give it this shebang, the line that tells the system how to run the file:

```py
#!/usr/bin/env -S uv run python
```

Then make it executable and run it against your API:

```sh
$ chmod +x examples/<your-example>.py
$ ./examples/<your-example>.py
```